Step 1: Baseline in Anthropic's single agent loop kit ends with a wait. After sending the check-in that reports the unchanged system's results and asks one question, Claude is told not to start changing the system until the person answers. Once the answer arrives, Claude ticks "Main eval agreed and baseline measured" in the plan's status list.